Some tool settings for a Claude Managed Agents agent are defaults, such as the permission policy, while others concern one tool, such as switching `web_search` off. The Go SDK stores the first kind in `DefaultConfig` and the second in `Configs`, both belonging to `anthropic.BetaManagedAgentsAgentToolset20260401Params`. A pointer to it becomes the `OfAgentToolset20260401` variant in the agent's `Tools` slice. Selecting `auto` as below requires Go SDK 1.72.0+.

```go
toolset := &anthropic.BetaManagedAgentsAgentToolset20260401Params{
    DefaultConfig: anthropic.BetaManagedAgentsAgentToolsetDefaultConfigParams{
        PermissionPolicy: anthropic.BetaManagedAgentsAgentToolsetDefaultConfigParamsPermissionPolicyUnion{
            OfAuto: &anthropic.BetaManagedAgentsAutoPolicyParam{},
        },
    },
    Configs: []anthropic.BetaManagedAgentsAgentToolConfigParamsUnion{
        {OfWebSearch: &anthropic.BetaManagedAgentsWebSearchToolConfigParams{Enabled: anthropic.Bool(false)}},
        {OfWebFetch: &anthropic.BetaManagedAgentsWebFetchToolConfigParams{Enabled: anthropic.Bool(false)}},
    },
}
tools := []anthropic.BetaAgentNewParamsToolUnion{{OfAgentToolset20260401: toolset}}
```